**What happens to a waiting connector when the app goes into review?**

*Q: Hi all! We asked Anthropic to review our connector so that people get the Continue with Claude dialog. Marketing now wants a change to the OAuth app, and that change will start an app review. What becomes of the request we already have open?*

It gets canceled. With sign-up from your connector (in beta), a change to the OAuth app that starts a review cancels an open connector review request. The app here is the one that your live server uses, not your test app.

Expect the connectors in that request to return to **Test link only** or **Not approved**. Let the app's review end, and after that request the connector review again. As with the rest of signing in with Claude, this behavior can change during the beta.